Amara, a developer at a nonprofit, is moving a spreadsheet agent to a fresh machine. She has Python ready and asks whether anything else must be present for formula values to be computed.

It needs LibreOffice. The `xlsx` skill in the Excel demo of Anthropic's claude-agent-sdk-demos repository lists LibreOffice as required for formula recalculation, which it performs through a script named `recalc.py`. The skill tells Claude that it can assume LibreOffice is installed, so Amara should make sure it is on the new machine. She does not have to configure it for the script by hand, because `recalc.py` automatically configures LibreOffice on first run. The skill's workflow runs the script on a saved workbook like this:

```bash
python recalc.py output.xlsx
```

That step is mandatory whenever the file uses formulas.